**Fields accepted in `configs` of an MCP toolset**

`configs` is an array on an `mcp_toolset` entry in Claude Managed Agents (beta), and it sits beside a `default_config` object. Both apply to the tools that the Model Context Protocol server exposes. An item in `configs` accepts three fields and no others: `name`, `enabled` and `permission_policy`. The `name` is the bare tool name exactly as the server reports it.

```json
{ "name": "list_issues", "enabled": true }
```